**What's `incomplete_content` for? Does Claude need it back to know where it stopped?**

Claude doesn't need it from you. In a paused response from Resumable Messages, a beta feature of the Claude API, `incomplete_content` shows the output that was still unfinished at the pause. A text block that was cut mid-word looks like this:

```json
"incomplete_content": [{ "type": "incomplete_text", "text": "An ind", "citations": null }]
```

Treat the field as informational, and never put its items into `messages`. The resumption token in `stop_details.resumption` stands for the incomplete block, and the API replays that block when you resume. Your resuming request carries only the complete blocks from `content` plus the token.